"Here's what I'll write. Flag anything wrong or thin before I commit." With that line, a lawyer bringing a new matter into Anthropic's litigation-legal plugin gets a chance to correct the record before it is saved. Claude is instructed to present it together with the structured row for the matter log, `_log.yaml`, and the narrative text for `matter.md`. The instruction comes from the `/matter-intake` skill in the claude-for-legal GitHub repository.